Copy Any Design is a plugin made by WeInc and listed in the Claude marketplace. It starts from a website that a user likes and produces the user's own live website in that design. The look comes from the admired site, while the name and the words on the new pages are the user's.